The GKE metadata server returns a Google-signed identity token once GKE Workload Identity is enabled and the Kubernetes service account is bound to a Google service account. Its issuer (`https://accounts.google.com`), its `email` claim, and the URL used to fetch it are the same as on Cloud Run and Compute Engine (GCE). The Anthropic-side configuration for Workload Identity Federation (WIF) to the Claude API is therefore done exactly as for those environments.